**Body format for setting workspace rate limits, Claude API?**

Send a JSON object with a `limits` array to `POST /v1/organizations/workspaces/{workspace_id}/rate_limits/{rate_limit_id}`, the Set Workspace Rate Limits endpoint in the beta organization API. Every item is a `BetaWorkspaceRateLimitUpdateValue` object with two fields: `type`, the rate limiter type, and `value`, the new limit or `null` to clear the override.

```json
{
  "limits": [
    {
      "type": "fast_itpmca",
      "value": 0
    }
  ]
}
```

The array needs at least 1 item and accepts at most 16, so an empty `limits` array falls outside the allowed range.